A fresh thread is the starting point for each lookup that Claude makes through `ask_caisey`, the tool that reaches CAIS's assistant CAISey, which is why the opening question omits `session_id`. Earlier threads are off limits: Claude is told not to list them, read them back or continue them, and having been handed tools that can do so changes nothing. A session ID that arrives in the dispatch, appears in the output of `list_caisey_sessions` or turns up elsewhere is never one to use. These instructions come from `providers/cais/ask-caisey.md` in Anthropic's Claude for Financial Advisors plugin, at anthropics/claude-for-financial-advisors on GitHub.